**Design note: navigation and process in a data analysis Agent Skill**

This note records how we plan to structure `bigquery-skill/`, an Agent Skill that Claude will use for BigQuery data analysis.

*File layout.* `SKILL.md`, the main instruction file, handles overview and navigation. A `reference/` directory holds one file per domain: `finance.md`, `sales.md`, `product.md` and `marketing.md`. Each dataset appears in `SKILL.md` as one linked line:

```markdown
**Finance**: Revenue, ARR, billing → See [reference/finance.md](reference/finance.md)
```

*Lookup.* A "Quick search" section in `SKILL.md` supplies grep commands that find specific metrics in those files:

```bash
grep -i "revenue" reference/finance.md
grep -i "pipeline" reference/sales.md
```

*Multistep analysis.* Longer tasks will use the checklist pattern, in which Claude copies a list of steps into its response and checks them off. The pattern applies to any complex, multistep process, including analysis that runs no code. Our model is a five-step research synthesis workflow: read all source documents, identify key themes, cross-reference claims, create a structured summary, and verify citations.

*Handling failure.* Each workflow will close with a verification step that names an earlier step to return to. Two precedents guide the choice of target. The research synthesis workflow goes back to Step 3, cross-referencing claims, when citations are incomplete. A PDF form filling workflow goes back to Step 2, creating the field mapping, when output verification fails. In neither case does Claude restart from Step 1.